The `display` field of the Messages API `thinking` parameter, set to `"summarized"`, lets a developer read Claude's interleaved thinking, meaning its reasoning between tool calls. In the Python SDK the argument to `client.messages.create` looks like this:

```python
thinking={"type": "adaptive", "display": "summarized"}
```

With that in place, read the thinking blocks in each response of the tool loop. When a request returns a tool result to Claude, the response can start with thinking about that result.